**CLI command to get the OIDC issuer of my EKS cluster for Anthropic?**

*The Claude Console setup wants an issuer URL and I don't know where it lives.*

Ask EKS for it, substituting your cluster's name:

```bash
aws eks describe-cluster \
  --name <cluster-name> \
  --query "cluster.identity.oidc.issuer" \
  --output text
```

The result resembles `https://oidc.eks.us-west-2.amazonaws.com/id/6FA42E7BFDE8549CB...`. Register that URL as the federation issuer when pods use projected service-account tokens for Workload Identity Federation with the Claude API. Every EKS cluster has a unique OIDC issuer, so a value taken from one cluster does not describe another. If you operate several clusters, run the command against each and register one issuer per cluster.